**What can go in the body when starting a Claude Managed Agents session? Is the agent version mandatory?**

Under the `managed-agents-2026-04-01` beta, a `POST /v1/sessions` body can include `agent`, `environment_id`, `async_tools`, `title`, `resources` and `budget`. The version can be left out: `{"type": "agent", "id": "agent_abc123"}` also works. The agent itself must already exist.

```json
{
  "agent": { "type": "agent", "id": "agent_abc123", "version": 1 },
  "environment_id": "env_abc123",
  "async_tools": { "type": "enabled" },
  "title": "Code review session",
  "budget": {
    "type": "limit",
    "max_list_cost": { "amount": "2500", "currency": "USD" }
  }
}
```

Here `title` labels the session, and `budget` sets a hard spend cap in cents, so `"2500"` is $25.00. Adding a `resources` array lets you mount something such as a GitHub repository through a `github_repository` entry.